A platform team routes Claude Desktop's model requests through its own inference gateway and hosts the company's plugin manifest at the same origin. The manifest needs authentication, and the team lead dislikes the idea of issuing everyone a second token just for plugin downloads.

No second token is needed. Claude Desktop v1.32352.0 (2026-08-17) added `inferenceCredential`, then in beta, as a value of `allowedPluginMarketplaces[].credentialKind`. With it, marketplace fetches carry the same bearer credential that the app already sends the gateway for inference. It is meant for `url` marketplaces (a hosted `marketplace.json` with zip-archive plugins) on the inference gateway's own origin. In JSON configuration:

```json
{
  "plugins": {
    "marketplaces": [
      {
        "source": "url",
        "url": "https://gateway.example.com/marketplace.json",
        "credentialKind": "inferenceCredential"
      }
    ]
  }
}
```

An entry whose `installationPreference` is `auto_install` or `required` must also set `manifestSha256`.